**Reference checks on `issuer_id` and the target (Claude API federation rules)**

The `issuer_id` field of a Claude API Create Federation Rule request (`POST /v1/organizations/federation_rules`) is the tagged ID of a federation issuer, and `target.service_account_id` is the tagged ID of the service account to mint tokens for. Both must point to objects that already exist in the same organization as the rule. An invalid reference is rejected with a 400 error. The endpoint validates the workspace reference as well.